An add-in engineer tries to put a title banner across six columns of a live Excel sheet. He joins the cells first, writes the text second, and gets an error. The lbo-model skill in Anthropic's anthropics/financial-services repository, which completes LBO (Leveraged Buyout) templates, warns of this merged-cell pitfall in Office JS. Calling `.merge()` and then setting `.values` on the merged range throws `InvalidArgument`, because the range still reports its original dimensions.

The fix reverses the order. The value goes into the top-left cell alone, and the full range is merged and formatted afterwards:

```js
ws.getRange("A7").values = [["SOURCES & USES"]]
ws.getRange("A7:F7").merge(); ws.getRange("A7:F7").format.fill.color = "#1F4E79";
```

The color `#1F4E79` is the dark blue that the skill uses by default for section headers.